**Swapping my authorization code for a token on `auth.claude.com` gives `invalid_grant`. The code is seconds old, so it can't be expiry. What else could it be?**

Expiry is only one cause. At the code exchange in Claude Platform OAuth (beta), `invalid_grant` means one of these:

- The code has expired (it lasts 5 minutes) or was used before (it's single use).
- The person who gave approval has since signed out.
- The `redirect_uri` or the PKCE `code_verifier` you sent doesn't match the code.
- The customer approved again with identical scopes while their connection has a refresh token.

A mismatch consumes the code, so correcting the parameter and resending that code won't work. Refresh requests can return `invalid_grant` too, and those follow the separate procedure for failed refreshes.